To find vulnerabilities and get them fixed, a security researcher would scan the code, check that each finding is real and suggest a focused repair. Anthropic says one of its products approaches code in that same researcher-like way, covering the scan, the validation of findings and the proposal of targeted patches. The product is Claude Security.